Sentiment maintenance assesses whether a Claude customer support chatbot keeps or improves the customer's sentiment over a conversation. Sentiment analysis tools take a reading at the beginning and another at the end of each conversation, and the target is maintained or improved sentiment in 90 percent of interactions. Customer satisfaction score (CSAT) is a related business-impact metric that shows how satisfied customers are with their chatbot interaction. It usually comes from post-interaction surveys, and the target is 4 out of 5 or higher.